**Q: I'm wiring up console tracing for the Anthropic Go SDK and my editor can't resolve `sdktrace` or `stdouttrace`. Which OpenTelemetry packages do I import?**

Four OpenTelemetry packages cover a setup that prints the SDK's spans to the console:

```go
import (
    "go.opentelemetry.io/otel"
    "go.opentelemetry.io/otel/exporters/stdout/stdouttrace"
    "go.opentelemetry.io/otel/propagation"
    sdktrace "go.opentelemetry.io/otel/sdk/trace"
)
```

`sdktrace` is an import alias for `go.opentelemetry.io/otel/sdk/trace`, so you have to write the alias yourself. It supplies `NewTracerProvider` and `WithSyncer`. The `stdouttrace` package supplies the console exporter through `stdouttrace.New`. From `otel` you call `SetTracerProvider` and `SetTextMapPropagator`, and `propagation` gives you `TraceContext{}`, the propagator that lets the SDK send a `traceparent` header to the Claude API.